**Worked example: from a question to a new alert with the Bitsight MCP server**

The Bitsight MCP server connects Claude to an organization's Bitsight data and API. This example follows an analyst who wants to review a vendor and then create an alert.

*Step 1: see what the API offers.* The analyst asks Claude which Bitsight operations deal with alerts. The server supports discovery of this kind: it can list API groups, list and search operations, and read full OpenAPI schemas.

*Step 2: read the data.* Next comes a request for the vendor's company rating and its findings. Both are among the data that the server can pull into the conversation, along with alerts, vendor portfolios and threat intelligence.

*Step 3: ask for a change.* The analyst asks Claude to create an alert. This is a write operation, as updating a vendor record would also be. The exact action and its parameters are shown first, before anything runs.

*Step 4: confirm.* The analyst reads the action and parameters. The write runs only after an explicit confirmation from the analyst.

All of the server's work goes through nine tools, named in Bitsight's Claude marketplace listing as follows:

```
invoke_mutate_api
invoke_query_api
list_api_groups
list_apis
read_api_schema
resolve_term
search_apis
search_kb
submit_api_advice
```